A mobile engineer has a demo this afternoon and wants to decide for herself which review findings get attention today. The `/feature-dev` workflow in Anthropic's Feature Development Plugin leaves that choice with her. In Phase 6 (Quality Review), three `code-reviewer` agents examine the new code in parallel. When they finish, their findings are consolidated and the highest-severity issues are identified. The results are then presented to her with three options: fix now, fix later, or proceed as-is. Issues are addressed according to the option she picks. The plugin's README shows sample output that lists "High Priority Issues", such as missing error handling in an OAuth callback at `src/auth/oauth.ts:67`, followed by "Medium Priority" items, and it closes with the question "What would you like to do?"